# Message Batch processing time and expiry

A Message Batch is a group of Messages requests that Claude's Message Batches API processes asynchronously. The system handles each batch as fast as possible, and most complete within 1 hour. Results can be accessed when all messages have completed or after 24 hours, whichever comes first. If processing does not complete within 24 hours, the batch expires.